A mobile game studio keeps its code, bug reports and build pipelines in GitLab. Several times a day, the producer asks an engineer whether the latest build passed, or copies a bug number into chat so that someone can look it up. She would like Claude to answer those questions in the team's channels.

Claude Tag covers this through its GitLab connector. Once GitLab is connected, Claude can read and search projects, manage issues, comment on merge requests, and check pipeline status. All four kinds of work go through the GitLab REST API. The connector holds exactly one access token, so her admin creates one token in GitLab and adds it under **Organization settings > Claude Tag > Claude's connectors**. Because the connector is API-only, the token doesn't authenticate git, and pushing to a project over HTTPS fails.